The agent toolset of Claude Managed Agents (beta) defaults to `always_allow`, so every call runs without approval. Keep that for `read`, `glob` and `grep`, which read sandbox files and change nothing. Give `bash`, `write` and `edit` the `auto` policy, switching one to `always_ask` if its changes outside the sandbox are irreversible, and switching `bash` if you relay end-user text. Python entries for the toolset's `configs`, for an application that relays such text:

```python
[
    {"name": "read", "enabled": True, "permission_policy": {"type": "always_allow"}},
    {"name": "edit", "enabled": True, "permission_policy": {"type": "auto"}},
    {"name": "bash", "enabled": True, "permission_policy": {"type": "always_ask"}},
]
```